Payouts, transfers, withdrawals and payments made by an agent on Claude Managed Agents (beta) should each be approved by a person. Neither `always_allow`, which skips approval, nor `auto`, which leaves the evaluation to the server, meets that need. When the money-moving tool is a custom one executed by your own application, the application should hold off on each call until human approval has been given. The `permission_policy` value that makes every call wait for that approval is `always_ask`.